**Optional diagnosis fields of the downtime record**

Among the optional diagnosis fields in the claude-for-manufacturing plugin's downtime record, `diagnosis_ref` points to the ranked diagnosis, `leading_cause` gives the top-ranked candidate as text, `cited_work_orders` lists maintenance work orders supporting that cause, and `pm_adjustment_proposed` says whether a PM (preventive maintenance) plan change was drafted. `leading_cause_confidence` is an enum of `high`, `medium` or `low`, never a bare percentage.

```yaml
diagnosis_ref: "diagnosis/2026-09-08/HAAS-VF4-02"
leading_cause: "Spindle bearing failure, accelerated by coupling misalignment"
leading_cause_confidence: medium
cited_work_orders: ["LMB-14022", "LMB-13781"]
pm_adjustment_proposed: true
```